`release_notes` and `created_by` are two fields on a plugin version object in the Claude Enterprise Plugins API. The first returns the notes sent with the upload, and claude.ai displays them in the version history. The second identifies the uploader, for example `{"type": "api_actor", "api_key_id": "apikey_..."}`. Alongside them, the version has `display_name`, `description`, `manifest_version`, `content_scan`, `components` and `reach`. Those six match the fields that the plugin object reports for its served version, except that here they describe this one version.